Refusal categories classify Claude API refusals. The refusal category takes one of several values, and Claude Platform specifies three things for every value: what that value covers, which models return it, and how an application should handle it. A developer who sees a particular category on a refusal can look up its meaning, the models associated with it, and the handling together.